**Two levels of scope in a Claude Platform organization**

Requests to Claude Platform fall into two groups. A small group operates on the organization as a whole. Admin API calls are the main example: they create, list and archive workspaces and manage who belongs to them, and they require Admin API credentials. Workspaces and organization members are organization-level objects, so they are not administered from inside a workspace.

All remaining requests execute in exactly one workspace, a subdivision of the organization used to separate projects, environments or teams. Such a request reaches only what that workspace contains. On the Claude API, the type and scope of the key determine the workspace. Two cloud platforms work differently, since those key types don't apply there. On Claude Platform on AWS the request names its workspace in the `anthropic-workspace-id` header, and on Claude Models on Google Cloud (Anthropic managed) it does so in the base URL.

The boundary covers stored resources. Suppose a search team uploads a document through the Files API, submits a Message Batch through the Batch API and creates a Skill through the Skills API, all in a workspace named Search. A request running in a workspace named Support can reach none of the three. Prompt caches follow the same isolation on the Claude API and on some cloud platforms.

MCP tunnels straddle the two levels. Each tunnel is created in a workspace, and both the Console **MCP tunnels** list and the MCP server picker for Claude Managed Agents display only the tunnels of the current workspace. The limit, however, is counted across the organization: 10 active tunnels in total. If Search holds seven active tunnels, every other workspace shares the remaining three.